Cody, the Claude-powered AI workflow builder in Agemo's CodeWords platform, is able to self-improve through continuous learning, according to Anthropic's case study on CodeWords. The learning happens as Cody orchestrates new workflows and generates new code that follows CodeWords' rules and standards. The study also stated that CodeWords reviews product usage and suggests updates to its own context.